Code that starts the model's reply for it, or that tunes sampling, needs cleanup before it targets `claude-fable-5-2` (Claude Fable 5.2) or `claude-mythos-5-2` (Claude Mythos 5.2). Writing the opening of the assistant message is called prefill, and both models answer it with a 400 error, so move that guidance into the system prompt. For sampling, leave out `temperature`, `top_p`, and `top_k`, since certain values trigger a 400 error as well. Claude Fable 5.1 follows the same two rules.